A risk analyst at a lender has to assess several kinds of exposure for each review. He wants one agent in charge, experts for each area, and the analyses inside each area running at the same time.

That arrangement matches a hybrid pattern in Anthropic's Building Effective AI Agents guide called "hierarchical systems with parallel processing." It has two layers. At the top, a supervisor agent delegates to specialist agents. Below it, the specialists coordinate parallel workflows, which are analyses that run simultaneously.

The guide illustrates the pattern with a case close to the analyst's own: a financial risk assessment supervisor might delegate to credit, market, and operational risk agents, and each of those runs parallel analyses within its domain. Following it, he would define one supervisor and three specialists, and leave the parallel work to the specialists.